**Getting indented JSON, not a box, from the `ant` CLI**

For indented JSON from a Claude API response in the `ant` CLI, the format to request is `json` or `auto`. The value `pretty` does not mean pretty-printed JSON: it frames the response in a box for a human reader, so a JSON parser can't use it.

```bash
ant models retrieve --model-id claude-opus-5-6 --format json
```

These values belong to the `--format` flag, whose other options are `jsonl`, `yaml`, `raw`, and `explore`.